A ticket-routing service prints the thread name in every piece of code that handles Claude's asynchronous replies. The developer expects one family of names and sees several.

In the Anthropic Java SDK, the client's completion executor starts async requests, processes responses and runs callbacks chained with methods such as `thenApply`. Three cases fall outside it:

- A callback added once the future has already completed runs on whichever thread adds it.
- Methods ending in `Async`, such as `thenApplyAsync`, don't use the completion executor.
- Handlers for async streams, which receive a response chunk by chunk, run on the `streamHandlerExecutor`.

The first case explains why identical code can log different threads: a `thenApply` attached before completion runs on the executor, and one attached afterwards runs on the attaching thread. Supplying a custom `completionExecutor` doesn't move these three kinds of callback onto it.